**Does this bucket need replacing before it gets Safety Cases?**

Some customer-owned buckets used with Enterprise Frontier Safeguards (EFS, in beta) on Claude Platform accept Transcripts and Safety Cases, and others have to be replaced first. The roles that give Anthropic access to the bucket tell you which kind you have. A bucket that must be replaced shows fixed names such as `anthropic-efs-ingest`; you then move to a new bucket and pick it in both storage settings, for Sealed Safety Data and for Safety Cases and Transcripts. A bucket that is ready shows role names beginning with `anthropic-efs-<RoleDigest>-`.